**No delete option on my archived Claude project. Bug?**

That's expected behavior. Claude doesn't let you delete a classic project while it is archived, and the delete option only appears once the project has been unarchived.

To unarchive it, open the archived projects tab on the Projects page, locate the project, click the three dots ("..." button) in the upper right corner, and select "Unarchive." After that, open the project's three-dot menu, select "Delete," and confirm with "Yes, delete."

Be sure before you confirm, since deletion is permanent and the project's chats, files, and instructions can't be restored.